**Opting out of `/feedback` reports on the Claude API**

A Claude Code user on the Claude API can send Anthropic a report containing conversation history and code by running the `/feedback` command, and this reporting is enabled by default. Before submitting from the feedback dialog, the user chooses how much history to include, with the current session alone as the default. To turn the reports off, set the environment variable `DISABLE_FEEDBACK_COMMAND` to `1`:

```bash
DISABLE_FEEDBACK_COMMAND=1
```